The Enterprise Search digest skill, from Anthropic's anthropics/knowledge-work-plugins repository, spells out what Claude should gather from chat and email. In chat, Claude is to search for messages mentioning the user with `to:me`, check the channels the user is in for recent activity, look for threads the user participated in, and identify new messages in key channels. In email, Claude is to search recent inbox messages, identify threads with new replies, and flag emails containing action items or questions directed at the user.